Mei, a mobile developer, has never touched a compaction setting and wonders why Claude Code compacts her long refactoring sessions at different points on different models. The cause is the default auto-compact threshold. The auto-compact window is how full the context window can get before Claude Code compacts the conversation. With no window set, Claude Code waits until the conversation reaches the model's context limit, with exceptions. Sonnet 4.6 and Opus 4.6 without extended context compact at the 200K boundary. Current models with a native 1M window, such as the Fable models, Sonnet 5 and later, Haiku 5.5, and Opus 4.7 and later, compact near 400K tokens, or later in some cases. Cloud sessions can compact before these thresholds. Mei can run `/autocompact` with no value to see which window a given session uses.